**Which endpoints create and edit a scheduled deployment?**

*Writing raw HTTP against Claude Managed Agents. I'd guess PUT or PATCH for edits to a cron deployment. Correct?*

Both operations use `POST`. A scheduled deployment in Claude Managed Agents (beta) runs an agent on a recurring cron schedule, and these are the two calls:

```
POST /v1/deployments                    CreateDeployment
POST /v1/deployments/{deployment_id}    UpdateDeployment
```

The first creates the deployment. The second changes the configuration of an existing one, identified by its `depl_` ID in the path. With raw HTTP, send the `anthropic-beta: managed-agents-2026-04-01` header along with `anthropic-version` and your API key. In the Python and TypeScript SDKs, the matching methods are `client.beta.deployments.create` and `client.beta.deployments.update`, and the SDK adds the beta header for you.